**Briefing: OpenRush for a marketing team that uses Claude**

**What it is.** OpenRush appears among the plugins in the Claude marketplace. Its summary line reads: "SEO and competitor analysis with live search data: keyword research, rank tracking, gap analysis, and site audits". SEO stands for search engine optimization.

**What connecting it allows.** The listing names four activities that become available after connecting OpenRush to Claude:

1. Researching keywords.
2. Analyzing competitors.
3. Checking live Google search results.
4. Tracking the team's own search traffic and ad spend.

**What the listing says it is good for.** By its own description, OpenRush is useful when a team wants to find keywords to target or see why a competitor ranks above it. The listing also recommends it for following website traffic over time and for seeing which campaigns are paying off.

**Monitor and supporting tools.** Three tools in the plugin deal with monitors: `create_monitor`, `list_monitors` and `get_monitor_history`. The tool list also contains `log_change`, `export_dataset` and `describe_capabilities`. These six belong to a total of 24 tools that the OpenRush listing shows, and its page offers an "Add to Claude" link.